**Four user profiles: how people work with Claude Duet**

When Anthropic introduced Claude Duet, its app in which Claude acts as a proactive agent, it described how staff members and outside testers were using it. The company said its own people had used the app to accomplish more and also to leave more room for thinking and being present.

**Boris Cherny** leads the Claude Code team at Anthropic. On walks, he talks through his mental to-do list with Claude Duet, so the work does not wait for his desk.

**Chelsea Larsson** leads Anthropic's model and product behavior design team. Before leaving to be with her kids, she hands her to-do list to Claude Duet, which saves the results and delivers them as an evening report.

**Karan Ahuja** leads the team behind Claude Duet, a team that uses the app to build the product itself. His work with it covers scheduling user interviews, partnering on prototypes, and shipping code.

**Jess** is one of the outside testers. Anthropic gave early access to small business owners and entrepreneurs, and some of them have used Claude Duet to help run their businesses. Jess receives a rundown from Claude Duet every morning. A property showing had been placed on her calendar for the wrong day, and Claude Duet flagged it without being asked. She described the catch as "exactly the kind of thing I want caught without having to ask."